Documents that combine text, tables and charts, run on live data and stay up to date can be built through a plugin in the Claude marketplace. That plugin is Motley AI, which gives Claude a semantic layer of shared metric definitions over a connected business database. Its listing words the capability as "Build documents with text, tables, and charts that run on live data and stay up to date."